**Saving an output style for a project's later sessions**

An output style can outlast the current Claude Agent SDK session if it is written to a settings file. Stored under `"localSettings"`, the `Explanatory` style carries over to the project's future sessions, provided those sessions load `local` settings. Only an allowlisted key can be written, one per call, and the accepted key, timing, and version requirements are listed in the method's reference. The TypeScript method for this is `updateSettings()`, available on a streaming-input session object.

```typescript
// session is the object returned by query()
await session.updateSettings("localSettings", { outputStyle: "Explanatory" });
```